Marco manages an online furniture store whose product listings feed its TikTok ads. He is checking whether Claude's connection to TikTok's ad platform has anything that deals with product catalogs, since so much of his advertising depends on them.

The TikTok for Business plugin in the Claude marketplace lists six catalog tools among its 24:

```
catalog_get
catalog_feed_get
catalog_overview_get
catalog_product_get
catalog_set_get
catalog_video_package_get
```

Each name begins with `catalog_` and ends in `_get`. Apart from the plain `catalog_get`, the names refer to a feed, an overview, a product, a set and a video package. These tools are part of the TikTok for Business MCP Server, which its listing says is built on the Model Context Protocol (MCP) and connects Claude directly to the TikTok Ads platform. Marco can add the plugin from its marketplace page through the "Add to Claude" link.